Unpause is the lifecycle operation that puts a paused scheduled deployment back on its cron schedule in Claude Managed Agents (beta). A scheduled deployment starts agent sessions at set times, and after an unpause the first of them comes at the next scheduled occurrence. Triggers that fell inside the paused period are not backfilled. With the Python SDK:

```python
client.beta.deployments.unpause(deployment.id)
```